**The tiles on the map in the code-modernization pane keep flashing blue and yellow. I take it blue is a read and yellow is a write?**

That's right. In the live progress pane of Claude Code's code-modernization plugin, a tile lights up for a few seconds in blue when Claude or one of its agents reads it, and in yellow when one writes to it. A fan-out, where many agents work at once, can therefore be watched moving across the system.

Each tile is one module, sized by its lines of code. Tiles are grouped by business area, or by directory when no map has been made yet. Apart from the flashes, a tile's colour says how far its module has come, and the legend under the map names the colours in use.